**Is the Runpod plugin in the Claude marketplace an official one, or just something a community member put together?**

It is the official one. The Claude marketplace lists a plugin named Runpod, and its listing describes the contents as the official Runpod agent skills and MCP server. The listing also carries the "Anthropic verified" label. So there are two separate signals on the same entry: the agent skills and MCP server are presented as Runpod's official ones, and the plugin is marked as verified by Anthropic. Anyone looking for Runpod's official agent skills or MCP server in the Claude marketplace will find both bundled in this single plugin.